Before promising delivery dates, a developer at a nonprofit food bank on Claude Enterprise has to decide which Claude apps to include in the first release of a transcript browser. Coordinators draft with Claude in Google Docs and Microsoft 365, and the web team uses Claude Code.

The Compliance API's local session endpoints (users' machines and Claude add-ins) and remote session endpoints (the cloud) differ in maturity by product. They are stable for Cowork, Claude Code and Claude for Microsoft 365 sessions. Coverage is in beta for Claude Science, Claude in Chrome, Claude Tag, the new projects experience, and the Claude add-ins for Google Docs, Google Sheets and Google Slides.

A first release can rest on Claude Code and Claude for Microsoft 365, with Google Docs transcripts marked as beta coverage.